**Can I change those funny words like "Baking" that flash by while Claude Code is working?**

Yes. That rotating verb belongs to the spinner, the indicator Claude Code displays while a turn is in progress, and the `spinnerVerbs` setting controls it. Out of the box the key is unset, so you get the built-in list, which includes "Accomplishing", "Architecting", and "Baking". With the key you can add verbs of your own to the rotation or swap the built-in list for yours.

All four settings files accept it: user (`~/.claude/settings.json`), project (`.claude/settings.json`), local (`.claude/settings.local.json`), and the managed settings an organization deploys. This version adds two verbs:

```json
{
  "spinnerVerbs": {
    "mode": "append",
    "verbs": ["Pondering", "Crafting"]
  }
}
```